Diego supports forty account managers at an advertising agency. Their model menu is filled automatically from the provider and shows more choices than they need. He wants two models, with a specific one as the default.

The Claude Desktop on 3P key `inferenceModels` (an object array, since version 1.2581.0, named "Model list" in the app) sets the models shown in the picker. The listed models replace any that the app discovers, and the first entry is the default. Each entry is either a model ID string or an object whose `name` is required:

```json
[
  {"name": "claude-sonnet-5",
   "supports1m": true},
  "claude-opus-4-8"
]
```

Here `claude-sonnet-5` is the default. Its `supports1m` attribute adds a 1M-context variant and belongs there only if the deployment accepts 1M-token context for it. Diego must use his provider's exact model IDs.